**`client.Beta.Bedrock.Sessions.Threads.Events.StreamEvents`**

`client.Beta.Bedrock.Sessions.Threads.Events.StreamEvents` streams the events of a session thread in the Anthropic Go SDK's beta Bedrock namespace. Its endpoint is GET /v1/sessions/{session_id}/threads/{thread_id}/stream, which ends in `/stream` and not in `/events/stream`. The arguments are the context, a `threadID` string and `anthropic.BetaBedrockSessionThreadEventStreamParams`. It returns `*ssestream.Stream[anthropic.BetaManagedAgentsStreamBedrockSessionThreadEventsUnion]` without an accompanying `error`.

```go
client.Beta.Bedrock.Sessions.Threads.Events.StreamEvents(ctx context.Context, threadID string, params anthropic.BetaBedrockSessionThreadEventStreamParams) *ssestream.Stream[anthropic.BetaManagedAgentsStreamBedrockSessionThreadEventsUnion]
```